**The seven stages of replacing a beta MCP tunnel**

A Claude Enterprise MCP tunnel that displays "This is a beta tunnel" is replaced in seven ordered stages, which fall into three groups.

**Build (stage 1).** A new install goes next to the old one. It takes the name `mcp-tunnel-3`, keeps its files in their own directory, and follows the Helm or Docker Compose setup through the test tool call. The old install's chart is never changed, because with Argo CD or `helm template` nothing prevents chart 3 from replacing that install.

**Move (stages 2 to 4).** New connectors are added, members connect again, and the old connectors are then removed. The old install keeps running throughout.

**Retire (stages 5 to 7).** Retirement begins only when the move is complete. Every install of the old tunnel is stopped, the old tunnel is archived, which is permanent, and the old credentials are deleted last.

Docker Compose shows how retirement splits across stages. A host might hold the old install in one directory and `mcp-tunnel-3` in another. Stage 5 happens in the old install's directory:

```bash
docker compose down
```

Run in the `mcp-tunnel-3` directory, the same command would act on the new install. Stage 5 also includes removing the old install's renewal job from the host's schedule. The old `data/` directory stays until the tunnel is archived in stage 6, and stage 7 deletes it by its full path. A tunnel with more than one old install repeats stages 5 and 7 for each of them.